**File and path rules for plugin uploads**

The file and path rules of the Plugins API apply when a Claude Enterprise organization creates a plugin or a version. No file may be placed under a top-level `bin/` directory, so executables belong in another directory. Paths must be relative, must not contain `..`, and may use only letters, digits, spaces and `_ . - / ( ) ,`. Two files cannot have paths that differ only in letter case, Unicode normalization, or trailing dots and spaces; `Read.md` and `read.md` are such a pair.